A customer buying a SaaS wrapper of Claude, ChatGPT or Gemini, or a resold infrastructure-hosted foundation model such as Anthropic-on-Bedrock, Claude-on-Vertex or OpenAI-on-Azure, has two sets of terms to consider. One is the vendor's own contract and the other belongs to the upstream model provider, and neither should be reviewed in isolation. Such a vendor is distinct from a model provider like Anthropic, OpenAI, Google or Meta. Telling these cases apart is the job of the stacked-vendor accountability check in vendor-ai-review, a skill in Anthropic's claude-for-legal repository.